**`drop_block` vs `error`: what's the difference?**

They are the two possible outcomes when the Claude API's preserved-thinking check finds a mismatch. The check runs on models such as Claude Mythos 5.1 and Opus 5.5 and later. It verifies that each replayed `thinking` block's `signature` still matches the `system` prompt, the set of `tools` and the messages that came before the block.

Suppose your integration rewrites an earlier turn between requests. With `drop_block`, the reasoning after the edit point is lost. With `error`, the request itself fails. The trigger is identical in both cases, and so is the cure: stop rewriting what was already sent and keep the conversation append-only.